**Q: I'm comparing Amazon Bedrock and Google Cloud for running Claude. What choices do I get about where requests are routed?**

Amazon Bedrock gives you two endpoint types for Claude Sonnet 4.5 and later models. Global endpoints use dynamic routing, and regional endpoints provide guaranteed data routing. If the routing of your data must be guaranteed on Bedrock, the regional type is the one that offers it.

Claude Models on Google Cloud (Google managed) lists three types: global, multi-region and regional. The multi-region option is the extra category compared with Bedrock's pair. Keep the model condition in mind on the Bedrock side, since its global and regional offering is stated for Claude Sonnet 4.5 onward.